An infrastructure engineer runs Claude Code work on several of her company's own machines. Each one registers under its hostname, and the hostnames are long generated strings that nobody on the team can tell apart. The hostname appears because it is the default label a self-hosted runner registers with. Claude Code 2.1.248 added a way to override it, in the form `claude self-hosted-runner --client-label <label>`:

```bash
claude self-hosted-runner --client-label build-east
```

If she prefers to configure machines through their environment, the variable `SELF_HOSTED_RUNNER_CLIENT_LABEL` does the same job:

```bash
SELF_HOSTED_RUNNER_CLIENT_LABEL=build-east claude self-hosted-runner
```

In both cases the runner registers as `build-east`. A runner started with neither the flag nor the variable keeps registering under its hostname.